**Managed Devices (Red Team Access)**

Managed Devices is the requirement that decides which hardware can be used with Red Team Access in Anthropic's Cyber Verification Program. Approved Users, the people approved under the grant, must reach the Granted Workspace only from devices that the customer controls and that receive automatic or regularly scheduled operating-system updates. Personal devices are excluded. For government entities, a FISMA Authority to Operate with an annual independent Inspector General assessment against NIST SP 800-53, or an equivalent national scheme, satisfies this requirement.